**Troubleshooting participation in MCP working groups and interest groups**

*"I hold the project-wide Member role, but my working group doesn't count me for quorum."* In the Model Context Protocol (MCP) project, quorum counts WG Members, a tier held within one group. Member status and WG Member status are independent, so having one does not give you the other. Interest groups primarily use Observers, Participants and Facilitators and have the WG Member tier only if they adopt it because their work warrants formal decision-making.

*"I am listed as emeritus."* A WG Member is moved to emeritus status after 3 consecutive months without participating. Demonstrating renewed participation is the way back. While you are a WG Member, your entry in the group's member list needs a current name, organization and Discord handle.

*"My AI notetaker isn't allowed on the call."* Third-party AI notetakers and meeting bots are not permitted in group meetings, per the MCP Code of Conduct. The official Google Meet transcription is the single automated record a meeting may use.

*"Nobody answered my design question on Discord."* A group's Discord channel is meant for quick questions and coordination, and responses are best effort. Post long-form technical topics in GitHub Discussions in the modelcontextprotocol/modelcontextprotocol repository, where triage happens weekly. The group may have a category of its own there, since one is available on request.

*"We lost a working group vote and want another route."* The Lead escalates to Core Maintainers when a formal vote fails to resolve the matter, which covers a vote without quorum, a vote that does not pass, and a contested result.